**Resuming a task once a limit resets**

If a usage limit interrupts a task, Claude Code v2.1.234 or later can hold the session open and carry on with that task soon after the reset time passes. Two conditions apply: the session must be interactive, and you must be signed in with a claude.ai subscription. Earlier versions had no such wait. The behavior is called automatic continue, and you can switch it off.